Three details changed for tunnel-management code after June 22, 2026. The path became `/v1/tunnels` on the Claude API in place of the Admin API's `/v1/organizations/tunnels`, requests carried the `anthropic-beta: mcp-tunnels-2026-06-22` header, and the WIF scope was `workspace:manage_tunnels`. A migration window kept the old path available in the meantime. These changes made up the move of the management API for MCP tunnels, then in research preview.